**Where prompts from Claude's Office add-ins travel**

Prompts and responses in Claude for M365 go to the inference provider that the organization has chosen and nowhere else, whatever the configuration. Traffic to Anthropic's domains covers operational telemetry, feature configuration, and the interface of the add-in. Two features depart from this rule, and each works only with Claude account sign-in and inference at `api.anthropic.com`. They are dictation, which streams audio, and PowerPoint icon search, which sends search words. The Anthropic domain that relays content for both is `pivot.claude.ai`.